The 9-11 digit meeting number, rather than the Meeting ID returned by the API, is what the Zoom Meeting SDK for Web expects when joining, and a typo in it also causes a rejection. A deleted or expired meeting is refused too and has to be replaced with a new one, while a meeting that has not begun calls for waiting on the host or turning on "join before host". The partner-built Zoom plugin in anthropics/knowledge-work-plugins groups these cases in its troubleshooting guide under Error 3001/3610, "Meeting does not exist".